**Strange one: I returned my tool result before `expires_at`, yet Claude's script had already given up on it. Bug?**

That is expected behavior. In programmatic tool calling on the Claude API, Claude's code runs in a code execution container (tool version `code_execution_20260120` or later), and the response pauses when the code calls one of your tools. The paused response carries an `expires_at` timestamp, but that moment falls after the tool call has timed out. Claude's code stops waiting for a result after about 4 minutes, so a reply can beat `expires_at` and still arrive too late.

Don't treat the timestamp as your deadline. Send each result as soon as you have it, and consider making the tool itself run faster.